A 400 that rejects an entire Claude Managed Agents (beta) session create can come from the outcome events seeded into it. Two causes are including more than one `user.define_outcome` event and including one that lacks its `rubric` of grading criteria. Exactly one such event with a rubric is valid, and it saves a round trip by creating the session and defining the outcome together. The array that carries it is `initial_events`.